**Q: Configuring token issuance for our Claude sign-in back end. Where do I find the audience value, and how long should the JWT live?**

Save the signed-JWT settings on the app's **Client authentication** tab in the Claude Console first. The tab then displays the **Expected audience**. Have your identity provider put exactly that value in the `aud` claim of each client assertion, the JWT that proves a request comes from your app.

Keep the lifetime short and within your issuer's maximum lifetime, which is 1 hour by default. Anyone who intercepts a client assertion can use it until it expires, so a shorter lifetime shrinks that window. Signing in with Claude is in beta, and its parameters can change.